Several requests land on a computational team lead's desk in one week. One colleague wants antibodies designed. Another has a target whose key domain has never been solved experimentally. A third just wants a sequence to order by Friday without looking at any models.

None of them fits Binder Gauntlet, the Claude Code skill for de novo miniprotein binders in Anthropic's `anthropics/life-sciences` repository. Its guide lists four cases it does not suit. Antibody or peptide design is out because those use different tools. Targets with no experimental structure of the domain of interest are out as well. So is anyone who wants a sequence to order without reviewing the models; the guide expects users to judge results, since a confident prediction does not prove binding. The fourth exclusion is any target or purpose outside the user's declared use case.